Update Compliance Settings is the call that lets a Claude Platform on AWS organization enable the Compliance API programmatically, as an alternative to the toggle in the Claude Console. It is made with AWS credentials, and the IAM principal must have the `UpdateComplianceSettings` action on `Resource: "*"`. Reading the Activity Feed afterward also uses AWS credentials but depends on a separate IAM action, `ListComplianceActivities`.